The `ant` CLI is the command-line tool that Anthropic's Eval-Driven Agent Development workshop uses to create its cloud environment and its agent from YAML files. According to the workshop's README, macOS users install it with this command:

```bash
brew install anthropics/tap/ant
```

That command is given for macOS only. For Linux and Windows, the README refers readers to the docs. The workshop needs version 1.6.0 or higher.